Two coworkers at a logistics firm are starting the same Python chatbot project, one on a MacBook and one on a Windows laptop. The project is the Model Context Protocol (MCP) client from the MCP docs tutorial (version 2026-07-28), and `uv` sets it up. On macOS or Linux the commands are:

```bash
uv init mcp-client
cd mcp-client
uv venv
source .venv/bin/activate
uv add mcp anthropic python-dotenv
touch client.py
```

The Windows coworker runs the same `uv init`, `cd`, `uv venv` and `uv add` lines in PowerShell, and only two steps change. He activates the virtual environment with `.venv\Scripts\activate` and creates the main file with `new-item client.py`. Both machines end up with the `mcp`, `anthropic` and `python-dotenv` packages installed and a `client.py` file ready for the client code.